**Starting from zero with the Claude API**

*My weekend project needs to talk to Claude. Is knowing the API's URL enough, or do I have to sign up somewhere first?*

The URL alone isn't enough. The Claude API is a RESTful API served from `https://api.anthropic.com`, and two prerequisites come before your first call. One is a Claude Console account, which you get at `https://platform.claude.com/`. The other is a way to authenticate, so that your requests carry a credential. Since a weekend project probably runs on your own computer, signing in with the CLI command `ant auth login` covers that second requirement. Keep the two addresses apart: `platform.claude.com` hosts the Claude Console, while your code sends its requests to `api.anthropic.com`.